Careful reasoning on every step and a limit on the overall job are not competing choices on the Claude API. An agent on claude-opus-4-8 can reason thoroughly at each decision while still pacing the entire agentic loop against a token total. Per-step thoroughness belongs to the effort parameter, and the ceiling on total work across the loop belongs to task budgets, an advisory beta feature (header `task-budgets-2026-03-13`). Since the two complement each other, a developer can place `effort` and `task_budget` side by side in `output_config`.